**The three feed tiers of `reg-feed-watcher`**

`reg-feed-watcher`, in the regulatory-legal plugin of anthropics/claude-for-legal, pulls from three tiers. Tier 1 consists of free feeds, the Federal Register API and direct regulator RSS, and is always active in every installation. Tier 2 consists of paid feeds: a paid regulatory feed MCP and the CourtListener MCP. Tier 3 is manual entry, where the user pastes regulatory text or a summary. The second and third tiers are additive, used if configured and skipped if not.